"Either Axis Suffices" is one of the key principles in the Optimization Function Selection skill of the bio-research plugin, in Anthropic's knowledge-work-plugins repository. The skill evaluates research projects on two-axis frameworks; basic science, for instance, is scored on how much was learned and how general the object of study is. The principle holds that a project does not need a high score on both axes and only has to score well on one.